A junior infrastructure developer is building a table that shows, for each Claude setting in Slack, where it came from and an identifier for that place. Two of the levels give her nothing to put in the identifier column, and she suspects a mistake in her configuration.

The schema explains it. In the Anthropic Terraform provider, a public beta, the `anthropic_beta_claude_tag_slack_workspace` data source lists six settings levels under `sources.guest_policy` and `sources.instructions`. Two of them, `default` and `slack_default`, have no nested attributes, so there is no identifier to read from them.

The other four carry identifiers. `slack_channel` and `slack_parent_channel` each hold `slack_channel_id`, starting with `slch_`. `slack_workspace` holds `slack_workspace_id`, starting with `slws_`. `slack_grid_channel` holds a `slack` block with Slack's own `channel_id` and `workspace_id`. Her table can print the level's name for `default` and `slack_default` and leave the identifier blank.